**Q: Solo practitioner here. I assume the ai-governance-legal setup won't quiz me about an approval chain I don't have?**

That's right. For a solo practitioner or a small firm without a hierarchy, the cold-start-interview skill in Anthropic's claude-for-legal repository tells Claude to skip or reframe the escalation-chain questions. Rather than "who approves above your threshold," Claude asks "when do you call in outside counsel or a colleague for a second opinion." Escalation maps to "consult," not "route for approval." In the practice profile, the configuration file that the ai-governance-legal plugin's skills read, `## Governance team and escalation` is written around consultation triggers instead of internal approval levels.